To keep attackers from turning stolen authorization codes into access tokens with no user consent (the confused deputy attack), the 2026-07-28 Model Context Protocol (MCP) authorization specification requires consent per client. The user has to approve every dynamically registered client ahead of any forwarding to third-party authorization servers, and those servers may still ask for further consent afterward. This MUST-level duty falls on MCP proxy servers that use static client IDs.